**New resource or import? Deciding for a Slack channel**

The choice depends on whether Claude Tag already has the channel. One that was never set up can get a fresh `anthropic_beta_claude_tag_slack_channel` block in Terraform. One that was set up earlier has stored settings, and a first apply destroys for good whichever ones the block omits, so import it or spell out what should stay. To learn which case you have, look the channel up with the Claude Tag API, a beta for Claude Enterprise organizations: a returned channel is already set up.